`current-audio-change`, `active-speaker` and `host-ask-unmute-audio` are the audio events that the Zoom plugin's singleton hierarchy guide lists for the Zoom Video SDK for Web. Its share events are `active-share-change`, `peer-share-state-change` and `passively-stop-share`. Three further features have one listed event each: `chat-on-message` for chat, `recording-change` for recording and `caption-message` for transcription. Each is subscribed through `client.on()` with a payload callback.

```javascript
client.on('active-speaker', (payload) => { ... });
client.on('active-share-change', (payload) => { ... });
client.on('chat-on-message', (payload) => { ... });
```